**Q: I'm partway through Claude Tag setup and wanted a quick test, so I mentioned `@Claude` in Slack. It replied "Claude isn't on in this channel yet." Did I break something?**

Nothing is broken. Claude Tag isn't turned on until you finish the **Launch Claude Tag** step, so a mention sent while you're still in setup returns a notice that starts with those words. Go back to `claude.ai/admin-settings/claude-tag`, finish setup through **Launch Claude Tag**, and then mention `@Claude` again. The wording helps you tell cases apart later: a channel that gets turned off after launch shows a different notice.